# Worked example: adversarial review of a rate limiter in Claude Code

A developer has spent a session in Claude Code building a rate limiter from a plan written in `PLAN.md`. The diff is finished, and the open question is whether it matches the plan.

Claude Code has a built-in step for this, called adversarial review. Claude can spin up a fresh subagent, a separate agent that took no part in producing the output, and have it review the work from a new perspective. The developer types:

```text
Use a subagent to review the rate limiter diff against PLAN.md. Check that every requirement is implemented, the listed edge cases have tests, and nothing outside the task's scope changed. Report gaps, not style preferences.
```

The request gives the subagent a reference, `PLAN.md`, and three things to confirm:

1. Each requirement in the plan has been implemented.
2. The edge cases that the plan lists have tests.
3. The diff changed nothing beyond the scope of the task.

Its last sentence limits the report to gaps and leaves matters of style out.

The reason to bring in a new agent is independence. An agent that was not involved in constructing the rate limiter is more likely to catch errors or dangerous assumptions. That is a matter of better odds, and it does not guarantee that every defect will be found.

The same step applies beyond code. Adversarial review in Claude Code covers other work products too, so the developer can adapt the prompt by naming a different piece of work, a different reference file and different checks.